An accumulator helper for Claude Managed Agents live previews comes with three SDKs: Python, TypeScript and Go. It implements accumulate-and-reconcile, in which text from `event_delta` events is collected under `(event_id, index)` during generation and then discarded in favor of the buffered `agent.message` with the same `id`. Developers working in any other SDK write that logic by hand, against the event types generated for their language.